**Showing hook activity in a live timeline**

Lucía is building a debugging panel that lists everything her agent does. It displays messages well, but to see when hooks ran she had scattered print statements through her callbacks and matched them to the conversation by hand.

The Claude Agent SDK for Python can put hook events in the message stream. Version 0.1.74 added the `include_hook_events` option to `ClaudeAgentOptions`. When it is set, the CLI that the SDK runs emits hook events such as PreToolUse, PostToolUse and Stop, and the stream yields them as `HookEventMessage` objects.

```python
options = ClaudeAgentOptions(include_hook_events=True)
```

Her panel checks `isinstance(message, HookEventMessage)` for each item in the stream and draws those entries on the timeline. The option matches `includeHookEvents` in the TypeScript SDK.